A solo consultant, Tobias, keeps typing "make this post work for social" into Claude.ai and gets results that miss what he had in mind. Claude Academy's prompt pattern for repurposing content gives him a fuller shape: name the source piece, list the target formats, ask for brand cohesion with platform fit, and point to reference material. Applied to his article on supplier negotiation, it reads:

```
Repurpose this blog post about supplier negotiation into multi-channel content:
- LinkedIn carousel
- Twitter thread
- Email nurture sequence (5 emails)
- Podcast talking points
- Infographic outline

All content should feel cohesive to my brand but fitting for the platform. To better understand our brand voice, review past work in my Google Drive's 'Social' folder.
```

The last line depends on Google Drive being connected to Claude, so Tobias enables that connector first and names the folder that holds his earlier posts.